Two years ago, the office manager at a plumbing firm wrote a description for a dispatcher job. The position is open again, and he recalls that the old document is saved somewhere, though he did not think to mention it when he asked Claude for help.

The job-post-builder skill in Anthropic's Small Business plugin has Claude raise the subject. One of the fields in its role intake, the Phase 1 step that precedes any research or writing, is "Existing JD or template", where JD means job description. For that field, Claude asks whether a prior version sits in Google Drive, in M365, or on the user's Desktop.

The question goes into the same grouped message as any other missing details. The office manager can answer by saying which of those places holds his earlier dispatcher description.